Picture a cluster that began on the standard container runtime, `runc`, and later adopted gVisor or Kata for its self-hosted Claude Managed Agents sandboxes. Sessions created before the change are still under `runc`, sharing the node's kernel. Ending them takes two actions in a fixed order. First, copy out whatever files are worth keeping, because the next action deletes the sessions' `/workspace` volumes. Second, archive the sessions.